**Summaries attached to the wrong articles after a batch run**

*I sent a list of articles through Claude's Message Batches API from C# and paired result number n with article number n. Several summaries ended up on the wrong rows. Bug in the SDK?*

The pairing by position is the cause. Results from `ResultsStreaming` in the Anthropic C# SDK can come in any order, so the nth result isn't necessarily the nth request. Each result item carries `item.CustomID`, the custom ID that you set on the request, and that value identifies the request it belongs to. Put your article key in `CustomID` when building `Requests`, for example `CustomID = "article-7"`, and match on it afterward:

```csharp
await foreach (var item in client.Messages.Batches.ResultsStreaming(batch.ID))
{
    Console.WriteLine($"Result for {item.CustomID}");
}
```